Two entries in a university tech transfer officer's spreadsheet have different code names and different sponsors, one per region, yet they look like one molecule. She also suspects that small private firms are absent from it.

Both problems are addressed in the asset-comps skill, part of Anthropic's anthropics/life-sciences repository. A licensed or partnered molecule can carry a different code name and sponsor in each region, so the skill records these as `aliases` and the molecule is counted once. Private companies and academic sponsors often have no public filings, so the skill directs Claude to conference abstracts, sponsor pipeline pages and recent review articles to find their programs.

It also looks for generics and biosimilars of the standard of care that could arrive before the likely launch of the subject asset, the drug whose competitors are being listed.